Thinking titles have beta status on the Messages API across six platforms: the Claude API, Amazon Bedrock, Claude Platform on AWS, Claude Models on Google Cloud (Anthropic managed), Claude Models on Google Cloud (Google managed) and Microsoft Foundry. A title is a short line, streamed during reasoning, that reports Claude's current task. On those six platforms, every model that the feature supports can produce titles. Amazon Bedrock's `bedrock-runtime` endpoint is a separate case, with its own model list and a possible 400 error for the beta header on Claude 4.6 and earlier models.